An analyst reviewing accepted risks on claude.ai security controls can want two different answers from the Compliance API. If the question concerns the person who accepted a risk, the time of acceptance, and how long it lasts, the answer lies in the Security posture events of the Activity Feed. If the question is which risks apply now, or the job is a dashboard or a check of stored events, the endpoint's current results are the data to use.